A software engineer at an electronics assembler finds no ready-made connector for the company's cloud quality system, from the vendor or anyone else. The vendor does publish full API documentation, and she is tempted to cover every endpoint in it.

This is Tier 3 of the seven-tier access ladder in the Claude for Manufacturing plugin: a documented API with a scoped custom MCP wrapper, a small connector built over that API. The ladder calls it the usual answer for modern cloud ERP and QMS (quality management) systems.

The guidance runs against covering everything. The wrapper should be thin and include only the entities the plugin's skills actually need, not the whole API. At this tier the custom-connector skill produces the API assessment, scoped surface design, generated wrapper code, field mapping and deployment instructions, and an engineer reviews, deploys and hosts it.